**We use the MCP connector alongside a couple of tools our backend runs. Today a response had an `mcp_tool_use` block with nothing answering it. Did the MCP call get dropped?**

Check whether the same Claude API response also holds a client `tool_use` block, meaning a call that your code has to execute. If so, the MCP call is simply unfinished. An `mcp_tool_use` block from the MCP connector behaves the way a `server_tool_use` block does in a mixed turn: it can show up without a matching result block while the API waits on your client tools. No separate marker exists, so the absent result is your signal. Any logic that scans for unanswered `server_tool_use` blocks should scan `mcp_tool_use` blocks too.